A data engineer runs a scheduled pipeline at 3 a.m. that needs to call a Model Context Protocol (MCP) server. His workaround is to sign in himself each evening so that the job can borrow his session, and it fails whenever he forgets.

His case is machine-to-machine authorization: one program calls another and no end user is available for an interactive sign-in. The MCP proposal SEP-1046, created on 2025-07-23, addressed this case. It recommended amending the MCP authorization specification to list the OAuth client credentials flow as allowed. Under the proposal, the pipeline would authenticate as a client with either a JWT Assertion (RFC 7523, recommended) or a client secret over HTTP Basic authentication. SEP-1046 is Final and kept as a historical record, so he should take the exact requirements from the current MCP specification.